**What else belongs in the upgrade pull request?**

The pull request for a data-pipeline repair agent changes one Python line, from `model = "claude-fable-5-1"` to `model = "claude-fable-5-2"`. The reviewer asks whether that is really everything. It isn't: moving from Claude Fable 5.1 to Claude Fable 5.2 calls for five more checks.

1. **History edits.** If the agent builds `messages` itself, run the migration guide's prefix check test.
2. **Model switches.** Most models can't read Claude Fable 5.2's thinking blocks, so check any router or fallback.
3. **Computer use.** Outside Amazon Bedrock, `computer_20251124` returns a 400 error; declare `computer_toolset_20260801`.
4. **Advisor.** A Claude Fable 5.2 executor needs the advisor tool's `model` set to `claude-fable-5-2` or `claude-mythos-5-2`.
5. **Evals.** Rerun them with an effort sweep starting at the default, `high`.

The first four match the four changes that can break code written for Claude Fable 5.1.